Anyone looking for a token to paste or a `.env` file to fill in while connecting iMessage to Claude Code will find neither. What macOS needs instead is Full Disk Access plus one Automation prompt, shown once at the server's first send, and `/imessage:configure` has no way to verify that second item. The reason no token exists is that the iMessage channel plugin (`imessage@claude-plugins-official`) reads `~/Library/Messages/chat.db` directly.